# How to block claude.ai at the end of a move to Claude Desktop on 3P

Claude Desktop on 3P is the Claude desktop app configured to send model inference through a third-party provider: Amazon Bedrock, Google Cloud's Agent Platform (formerly Vertex AI), Microsoft Foundry, or your own LLM gateway. These steps are for admins of a Claude Enterprise organization who have reached the cutoff date and want to restrict Anthropic hosts on their network.

1. **Let users finish first.** On the cutoff date, have users complete their work in claude.ai and run the history import one last time. Sign-in import needs claude.ai, so a block placed too early breaks it.
2. **Keep admin access.** Admins still need the organization after the cutoff date to run final exports and remove users.
3. **Check how devices get their settings.** If they come from the Enterprise Admin Console, do not block claude.ai, api.anthropic.com, or the hcaptcha.com hosts at all. Use Tenant Restrictions to limit claude.ai and api.anthropic.com to your own organizations.
4. **With MDM or a bootstrap server, move the update feed.** By default the app reads its update feed from claude.ai and api.anthropic.com. Before blocking them, either set `updateViaUpdatesHost` to `true` and allow releases.claude.com, or turn off auto-update and distribute new versions yourself.
5. **Protect Web Fetch.** In Code sessions, Web Fetch checks each domain with api.anthropic.com and refuses the fetch when it cannot make that check. Set `skipWebFetchPreflight` to `true` before you block that host.
6. **Apply the block** on MDM or bootstrap deployments only after steps 1, 4, and 5 are done.